# Code review: a lead agent, a reviewer, and a skill

This pull request adds Claude API resources managed by `ant apply`, the `ant` CLI command that creates and updates resources from repository files.

`agents/lead.md`:

```markdown
---
name: Engineering lead
model: claude-opus-5-6
multiagent:
  type: multiagent_20261001
  subagents:
    type: enabled
    predefined_agents:
      - ./reviewer.md
---

You coordinate engineering work. Delegate code review to the reviewer.
```

`agents/reviewer.md`:

```markdown
---
name: Code reviewer
model: claude-opus-5-6
skills:
  - ../skills/pr-summary
---

You review pull requests for correctness, security, and readability.
```

`skills/pr-summary/SKILL.md`:

```markdown
---
name: pr-summary
description: Summarize a pull request's changes and risks in the team's review format.
---

# PR summary

List what changed, why, and anything a reviewer should look at closely, in three short sections.
```

**Layout: approved.** Both agent files are under `agents/`, which is how `ant apply` infers their kind. Each keeps its configuration in frontmatter and its system prompt in the body.

**Skill reference: approved.** `../skills/pr-summary` points at the directory, which matches how skills work. A skill is a directory with `SKILL.md` at its root, and it is uploaded as one bundle. The `skills/` location follows the convention.

**No hardcoded IDs: approved.** A relative path stands in wherever the API expects a resource's ID. The lead depends on the reviewer and the reviewer depends on the skill, so `ant apply` creates them in dependency order and fills in the real IDs itself.

**CLI version: change requested.** The pull request description says that 1.30.0 is enough. That is the minimum for `ant apply` in general, but `./reviewer.md` sits under `multiagent.subagents.predefined_agents`, and a path there needs 1.40.0 or later. The same minimum applies to paths under `multiagent.workflows.predefined_agents`. Please correct the description and check the version installed in CI.